**Which Python SDK method switches the version of a Claude Enterprise plugin that users get? I can't find anything called `rollback` or `promote`.**

Both operations go through `client.organization.plugins.update` in the Claude Enterprise Plugins API. Give it the plugin ID and the `served_version_id` you want members to receive:

```python
import anthropic

client = anthropic.Anthropic()

plugin = client.organization.plugins.update(
    "plugin_01Hq3vX8kZcN2mB7pR4tY9wL",
    served_version_id="pluginver_01Jd5sK2nQ8wE4rT6yU1iO3p",
)

print(f"id: {plugin.id}")
print(f"served_version_id: {plugin.served_version_id}")
```

The plugin that comes back carries the new `served_version_id` along with `served_version_pinned: true`, because the call pins the plugin to the version you named, and a pin cannot be removed afterward. The plugin must be organization-owned, and your Enterprise Admin API key needs the `write:plugins` scope.